**Show me the smallest Python example of Claude extracting contact details into a class, please.**

Here is the pattern for JSON outputs in Claude's Python SDK. Define a Pydantic model, create the client, and call `client.messages.parse()`, which is the recommended method:

```python
from pydantic import BaseModel
# ...


class ContactInfo(BaseModel):
    name: str
    email: str
    plan_interest: str
    demo_requested: bool


client = Anthropic()

response = client.messages.parse(
    model="claude-opus-5-6",
    max_tokens=1024,
    messages=[
        {
            "role": "user",
            "content": (
                "Extract the key information from this email: "
                "John Smith (john@example.com) is interested in our Enterprise plan "
                "and wants to schedule a demo for next Tuesday at 2pm."
            ),
        }
    ],
    output_format=ContactInfo,
)

print(response.parsed_output)
```

The class goes in `output_format`. The SDK validates the response and returns the parsed model in `parsed_output`, so this prints `name='John Smith' email='john@example.com' plan_interest='Enterprise' demo_requested=True`.